**What a `ui/` method prefix signals**

A JSON-RPC method name that begins with `ui/` belongs to the traffic between an in-chat interface and the application hosting it. Most messages in that traffic are new methods with this prefix. Others resemble something in the core Model Context Protocol (MCP), with `ui/initialize` as an example, and some are exactly the ones core MCP uses, like `tools/call`. Together these requests and notifications make up a dialect of MCP, the one spoken between MCP Apps and their hosts.